Comparing drug approvals and labels, gathering regulatory intelligence on the FDA and EMA, researching patent landscapes and freedom to operate, and carrying out due diligence and competitive intelligence are all listed as uses of one life sciences connector for Claude. The same list includes AI agents that require grounded biomedical evidence. It comes from the Claude marketplace listing for the Amass Connector.